**What the Safety Case and Transcript storage setting controls**

**Safety Case and Transcript storage**, on a workspace's Data retention page in the Claude Console, names the bucket for Enterprise Frontier Safeguards (EFS, beta) Transcripts and Safety Cases. These aren't sealed, so your team can read them. The Google Cloud Storage bucket chosen under **Sealed Safety Data storage** can be chosen here too. On Claude Models on Google Cloud (Anthropic managed), saving fails when no bucket is selected under this setting, and if the page doesn't show it, contact your Anthropic account team before saving.